**Can somebody give me a checklist for my migration ticket? Task: swap a legacy Claude workspace key for a personal or service account key.**

Four steps cover it:

1. **Decide the key type.** A personal key fits a tool that only you run, and a service account key fits a shared or unattended workload.
2. **Create the new key.** Scope it to the old key's workspace unless the integration needs several. An organization admin creates service account keys.
3. **Deploy the new key.** Replace the old one wherever the integration reads it, usually `ANTHROPIC_API_KEY` or a secrets manager entry. A key scoped to the organization also needs the `anthropic-workspace-id` header on Claude API requests.
4. **Retire the old key.** Disable it in the Claude Console, confirm that requests still succeed, then delete it.